The most demanding planning problems at Genspark go to several frontier models in parallel, and Claude then reconciles their plans into a single one. Claude also makes the step-by-step decisions in a task: picking the next tool from more than 150, and judging when more information is needed, when to backtrack, and when the time has come to summarize and return a result. According to Anthropic's customer story on Genspark, this is how the loop inside the Super Agent works.